**Q: How do the server code and the UI connect in Canopy, the app specified in Anthropic's re:Invent 2025 agent demo?**

Both sides build on `@canopy/shared`, the package that defines the API contract. The Canopy build plan, in the archived `riv2025-long-horizon-coding-agent-demo` repository, gives the backend handler files for projects, issues, sprints, boards, comments and search, with schemas imported from `@canopy/shared` for validation. A `lib/db.ts` file holds the DynamoDB client and table helpers, and `index.ts` is the Lambda entry point, acting as the router.

In the frontend, `api/client.ts` is a typed fetch wrapper that uses the endpoints from `@canopy/shared`. React Query hooks in `hooks/` wrap that client, and the UI components in `components/` consume those typed hooks.